**Measurements to redo after replacing Claude Fable 5.1**

Cost figures, latency figures, and effort choices gathered on Claude Fable 5.1 need fresh measurement once an application runs on Claude Fable 5.2. Instructions written for older models need a second look too, whether they live in system prompts, skills, or elsewhere. For example, a line asking for less thinking didn't stop Claude Fable 5.2 from thinking at `medium` effort and above in Anthropic's testing. For the effort choice, run your own evals across effort levels again, a procedure called an effort sweep.